**Telling added context from typed text**

Some text in a human message was not typed by the user in the message box but was added as context for the assistant. The Get chat messages endpoint of the Claude Compliance API can flag such blocks, but the signal works one way only: an unflagged block is not proof of user typing. Assistant messages, a message's last text block, and messages sent before 2026-10-09 never carry the flag as true. The field is `added_as_context`.